Splitting sentences can make a text longer, and up to 10% of extra length in a part of the report is accepted when that is the cost of doing so. The step permitted to add this length is the copy-edit pass. The allowance is written into `prompts/STYLE_GUIDE.md`, the report style guide of the Clinical Trial Forecast skill in Anthropic's anthropics/life-sciences repository.